Zod object schemas are the input format that the mcp-builder skill's SDK v2 quality checklist expects for tools in a Node/TypeScript MCP server. Each schema should include constraints and `.describe()` text, and `z.strictObject` is the choice where unknown arguments should be rejected. The skill's guide shows an object schema with a described field in its sample tool:

```typescript
import * as z from "zod/v4";

inputSchema: z.object({ name: z.string().describe("Who to greet") })
```